During a long migration of test fixtures to a new date format, Nadia keeps interrupting Claude Code to ask which files it has touched and how much each one changed.

The diff panel answers that without a question. It opens with `/diff` in fullscreen rendering, in a git repository, on Claude Code v2.1.287 or later, with a terminal at least 110 columns wide. The panel lists the changed files with their added and removed line counts, and each file's diff is shown under the list. Claude Code refreshes it each time Claude edits a file or runs a shell command, so Nadia can watch the counts move as the work proceeds. The list skips test files and generated files until she clicks their count line.

When she wants the screen space back, she runs `/diff` again or clicks the `✕` in the panel's header.